# Design Note: Data Handling for Threshold Compaction

**Purpose.** This note records how Claude Platform classifies threshold compaction for data handling. Threshold compaction is a beta feature: when a conversation's input tokens reach a configured trigger, the API generates a summary of the older context during the request.

**Scope.** The terms below attach to one endpoint and one parameter, namely `/v1/messages` called with `context_management`. That parameter is where a Messages API request opts in, by carrying a `compact_20260112` edit in `context_management.edits`, alongside the required beta header `compact-2026-01-12`.

**Zero data retention (ZDR).** The feature is eligible. The eligibility is qualified, because restrictions apply to the models that Anthropic designates as Covered Models. Any statement that threshold compaction is ZDR eligible should carry that qualifier.

**Where the summary travels.** The summarization runs on the server, yet its result is returned in the API response and round-tripped statelessly. In other words, the compaction output reaches the application as part of the response and makes its return trip from there, which is the detail Claude Platform gives alongside the ZDR status.

**HIPAA.** The feature is not eligible. ZDR and HIPAA are assessed separately, and here they have different answers:

| Program | Status for threshold compaction |
| --- | --- |
| Zero data retention | Eligible, with restrictions for Covered Models |
| HIPAA | Not eligible |

**Common misreading.** Seeing "ZDR eligible" and "stateless" together can suggest that HIPAA eligibility follows. It does not follow for this feature: a `/v1/messages` request that uses `context_management` for threshold compaction is outside HIPAA eligibility whatever its ZDR standing.